No bucket has to exist before you use your own encryption key on Claude Models on Google Cloud (Anthropic managed). You reach the Claude Console by opening it from the Google Cloud console, and you complete the own-key steps under "Add cloud resources" to set up the customer-managed key (CMEK). Permissions differ from the usual Organization Admin requirement for attaching keys: on this offering the person doing the setup holds `roles/claude.admin`.